# Connective Work and Expertise in Claude Cowork

Most jobs contain two layers. One is the core responsibility, and the other is a set of surrounding tasks shared with many other jobs. Anthropic named the second layer "the work around the work" in its article "How people are using Claude Cowork," and reported that it made up roughly half of usage in a sample of Claude Cowork sessions from May 2026.

The finding fits Anthropic's broader description of the product. Since its January launch, the company said, Cowork has become especially potent for "knowledge work," which centers on creating and exchanging information. A status update, a slide deck or a single report distilled from reams of research moves a project forward without being the hallmark of any one role.

Two categories made up that half: business process and operations, and content creation and copywriting. Anthropic called them overwhelmingly connective and showed why through their typical outputs. Onboarding checklists link new hires to institutional knowledge. Decks bring a decision or idea to a wider audience. Spreadsheets place disparate data points where they can be read, compared and tracked.

From this, Anthropic drew an inference. Its data suggested that people use Cowork to assemble and structure the information they can use to act on their expertise. It offered three hypothetical illustrations. A lawyer might hand over document formatting and filing, gaining time to apply legal judgment to challenging cases. A hiring manager might have Cowork schedule meetings and synthesize interview feedback, leaving more time for candidate conversations and evaluating work samples. A team lead might have it produce the deck that explains a difficult decision, and be freer to make the tough calls.